Enterprise Frontier Safeguards (EFS) affects batches in one of two ways, depending on the Claude Platform organization. If the organization has Legacy Zero Data Retention (ZDR), a workspace with EFS on refuses new batches. If the organization does not have Legacy ZDR, Anthropic stores the prompts and responses of those batches outside the organization's bucket, meaning outside the customer-owned storage connected for EFS.